The weather reading "72°F and sunny" has come back from an application's own lookup, and Claude's call for it was a `tool_use` block with the `id` `toolu_abc123`. To answer through the Messages API, the application puts the reading in `content`, copies the identifier into `tool_use_id` and sends the block in a message with `"role": "user"`:

```json
{"type": "tool_result", "tool_use_id": "toolu_abc123", "content": "72°F and sunny"}
```

Its `type` names it as a `tool_result` block.